`agentforce-test` is the skill in the Agentforce ADLC plugin that writes, runs and analyzes structured test suites for Agentforce agents. The suites cover both functional and security testing. Its triggers include a user writing or modifying test spec YAML (`AiEvaluationDefinition`) or running this command:

```
sf agent test create
```

The plugin is listed in the Claude marketplace on claude.com.